**Q: We moved from the Team plan to Enterprise and get a monthly usage credit for it. Can I see whether an admin turned that off?**

Yes, through the Compliance API. `GET /v1/compliance/activities` records `claude_enterprise_upgrade_credit_updated` when an organization admin cancels, or turns back on, the monthly usage credit the organization receives for upgrading from the Team plan to the Enterprise plan. The change applies to the credit together with the recurring monthly charge that accompanies it. The `action` field is `cancelled`, `resumed` (turned back on) or `unspecified`. To fetch only these records:

```
GET /v1/compliance/activities?activity_types[]=claude_enterprise_upgrade_credit_updated
```